**Making and configuring breakout rooms with the Zoom Windows Meeting SDK**

Setting up new breakout rooms, changing existing ones, choosing their settings and preassigning users to them all require one particular role in the Zoom Windows Meeting SDK. According to the breakout rooms example in the Zoom plugin, which Anthropic's knowledge-work-plugins GitHub repository hosts, those tasks belong to the Creator role. Its C++ interface is named `IBOCreator`.